**Q: Zoom Team Chat API keeps returning "invalid access token". Where do I look first?**

Check the scopes and the app type. The team-chat skill in the partner-built Zoom plugin, found in Anthropic's knowledge-work-plugins repository, says these errors are almost always caused by missing scopes or the wrong app type. Team Chat API calls require a user token with the right scopes. That token comes from User OAuth with the authorization code grant, and the typical scopes are `chat_message:write` and, for listing channels, `chat_channel:read`. Confirm that you are sending a user token, that it carries the scopes your call needs, and that the Zoom app is the right type. The skill's wording is "almost always", so other causes remain possible.